**`--debug-file` check for the auto mode classifier model**

`--debug-file` writes a log that shows which model Claude Code's auto mode classifier used. Start a session from your shell:

```bash
claude --permission-mode auto --debug-file classifier-debug.log
```

Have Claude run `curl https://example.com` so the classifier has a command to review. Then search the log for `classifier_request_started` and read the model after `model=`. If it is your model, `CLAUDE_CODE_AUTO_MODE_MODEL` (v2.1.302 or later) took effect.